**Q: Checking something: for trading multiples, forward-looking figures are favored over trailing ones, correct?**

Correct, according to the valuation reference of the initiating-coverage skill in the equity-research plugin of Anthropic's anthropics/financial-services repository. It marks the Next Twelve Months (NTM) basis, which is forward-looking, as preferred.

The preference doesn't remove the trailing figures from the work. The reference says to calculate trading multiples on both bases: Last Twelve Months (LTM), which is historical, and NTM. A multiple such as EV/EBITDA or P/E is therefore computed twice, once on LTM results and once on NTM figures.